An instructional coach receives a lesson package and asks why the prep sheet arrived as an ordinary document while the worksheet arrived as laid-out pages. The split follows `rendering/claude-artifact.md`, a file in the `k12-lesson-plan-creation` skill of Anthropic's repository anthropics/k12-teacher-skills. It tells Claude to turn each document in `lesson.json`, the lesson's content file, into either a Claude Doc or Design pages on one Design canvas, and to go by what the document needs rather than what it is called.

A Claude Doc fits when exact format and style don't matter to the reader, as with notes, a prep sheet or a plan an adult reads. Design pages are the choice as soon as element placement, spacing, font size or blank space matter, or the document must print exactly as laid out. A worksheet students write on qualifies, and so does a sheet an adult fills in by hand.